An on-call engineer wants to know when the access token for one of his team's MCP server connections runs out and whether it can be renewed. The `anthropic_beta_vault_credentials` data source in the Anthropic Terraform provider (public beta) lists a vault's credentials in `items`, and `items.auth.mcp_oauth` has three read-only attributes that cover this. `mcp_server_url` is a String marked Sensitive that holds the URL of the MCP server the credential authenticates against. `expires_at` tells when the credential's access token expires, in RFC 3339 format, and it is absent if the expiry isn't known. `refresh` holds the refresh token configuration, if the credential supports token refresh. A missing `expires_at` therefore tells him only that the expiry is unknown.